**Can a coworker reach my calendar through Claude in Slack?**

A teammate who shares a Slack channel with you has no way to use your calendar or email by asking Claude, even if you've had Claude use those tools in that same channel. Their request neither controls nor uses them. The tools in question are ones you added to your own claude.ai account, and Claude Tag (Claude in Slack) calls them personal connectors. They differ from the Claude Tag connectors an admin attaches to a channel, which give everyone who asks there the same access.